**Fallback names in Claude Code's `Co-Authored-By` trailer**

The default `Co-Authored-By: <name> <noreply@anthropic.com>` trailer, which Claude Code adds to commits while `attribution.commit` is unset, normally uses the model name, such as `Claude Sonnet 5`. It has two fallbacks. Claude Code writes `Claude` alone when it recognizes a Claude model but can't confirm the exact version. It writes `Claude Code` when the model ID can't be matched to any Claude model, as with a third-party model served through a custom `ANTHROPIC_BASE_URL`.